`FATAL: … .linear-tokens.json is not valid` is a startup error of the Linear × Claude Managed Agents bridge in `anthropics/claude-quickstarts`. It means that the bridge's token file, `.linear-tokens.json`, is corrupt. The bridge refuses to start on such a file, because reading it as empty would let any Linear workspace install. There are two remedies: fix the JSON, or delete the file and reinstall at `/oauth/authorize`.